**Pinning, editing, archiving and deleting a Claude project**

Pinning a Claude project gives quicker access to it. Earlier versions of the project page called this action starring, so older material may describe starring a project where the current page uses pinning. Beyond pinning, a project's details can be edited after it has been created, and the project itself can be either archived or deleted.